**Opening network hosts for a single sandboxed command**

When a sandboxed command in Claude Code's auto mode has to reach a particular host, that access can be limited to the command that asked for it. The September 14, 2026 release, version 2.1.271, introduced this: the command and its required hosts went through review together, the hosts were opened for that command alone, and any other host was refused. The feature was the per-command `allowed_domains`, offered on the Bash, PowerShell and Monitor tools when auto mode and sandboxing were both in use.